Ten million tokens read from cache come to $5 USD on Claude Opus 5 and $2 USD on Claude Fable 5.2. The gap follows from the per-million cache read rates, which are $0.50 for `claude-opus-5` and $0.20 for `claude-fable-5-2`. These prices are specific to each model. The threshold for using the feature is identical on both, because Claude Fable 5.2 carries over the 512-token prompt caching minimum from Claude Opus 5.